Should an agent's sessions run in a sandbox on your own infrastructure, or in a cloud sandbox that Anthropic manages? Claude Managed Agents, currently in beta, supports both the self-hosted choice and the Anthropic-managed one. The place where that decision is configured is the environment, one of the feature's four core concepts, and each session (a running instance of an agent) operates within one.